`/claude-api` is a command that lets Claude help migrate code to Claude Sonnet 5.6. The instruction after the command decides whether Claude changes the project or only reports on it. This form migrates an existing project:

```text
/claude-api migrate this project to claude-sonnet-5-6
```

A second form checks what would break and tells Claude to leave the code alone:

```text
/claude-api list what breaks moving to claude-sonnet-5-6. Don’t edit code.
```